# The ID token in signing in with Claude

Signing in with Claude is a beta option that lets a person create or link an account with a developer's product while adding that developer's remote MCP connector in Claude. It runs on OpenID Connect. The developer's authorization server sends a sign-in request to `auth.claude.com`, and the flow ends with a signed ID token, a set of claims describing who the person is.

The token carries only what the person approved on Claude's approval page. Three kinds of detail can appear in it:

| Detail | When it arrives | What it is for |
|---|---|---|
| User identifier (`sub` claim) | Part of the approved details | Finding the person's account |
| Email address | When the OAuth app requests the `email` scope | Matching an existing account, together with the `email_verified` claim |
| Name | When the OAuth app requests the `profile` scope and the Claude account has a name | Knowing the person's name |

The `sub` value does not change from one sign-in to the next as long as the person comes through the same OAuth app, which is why it serves as the lookup key. A name, by contrast, can be absent even when `profile` was requested.

Two limits protect the person. The credentials they use to sign in to Claude never reach the product. And an approval covering only the identifier, email address and name gives the OAuth app no ability to use Claude on their behalf or to bill them.

Obligations come with these details. Section 2 of Anthropic's Linked Identity Terms requires the developer to present a privacy policy and terms before creating an account for the person. That section also sets out when Sign-In Data, such as name and email address, must be deleted.